**How can I limit how long my agent runs and which tools it touches?**

I'm building with the TypeScript Claude Agent SDK and want two guardrails: a cap on back-and-forth turns, and a list of the tools it can use. Are there settings for those?

**Answer:** Both are options you pass to `query()`, the SDK function that runs the agent. `maxTurns` caps the number of conversation turns; the Claude Agent SDK Hello World example gives its default as 100. `allowedTools` takes an array of strings naming the tools that the agent can use.

```typescript
const q = query({
  prompt: 'Find every TODO comment',
  options: {
    maxTurns: 20,
    allowedTools: ['Read', 'Glob', 'Grep']
  }
});
```

That configuration allows at most 20 turns and lists three tools for reading and searching.